**`served_version_pinned`**

`served_version_pinned` is a boolean on the `BetaPlugin` object in the Plugins API for Claude Enterprise organizations. The served version is the version of a Plugin that claude.ai serves to members. The field turns true once that served version has been pinned, which can be done through the Update Plugin endpoint or in claude.ai. As long as it stays false, a new version normally becomes the served version at the moment it is stored.